Kenji asked Claude to port a large test suite, answered a question midway through, and returned later to find that some edited files were gone, though the task had carried on.

The port was a cloud thread in a Claude Code project, the public-beta feature where Claude runs each task as its own session. A cloud thread's sandbox pauses between turns and resumes when the thread continues. If the sandbox can't be resumed, the thread continues from a fresh clone of the repository, so uncommitted changes can be lost. On long tasks, Kenji should ask Claude to commit and push work in progress, for example: "Commit and push after each batch of tests you port." Because every new thread starts with the project's instructions, he can also state that rule there once.